The host has plenty of RAM, yet the startup log of a self-hosted Claude Managed Agents server reports an `event read limit` of only 512 MiB. A developer at a genealogy service, whose agent traces family trees through very long threads, started the stack with Docker Compose and never restricted the container.

The missing restriction explains the number. The event read limit is the most bytes of one thread's events that the server reads into memory, and a turn that reads a larger thread ends the session. By default, the limit depends on the container's memory limit. The `cma-server` container has no memory limit by default under Docker Compose, which gives 512 MiB.

The first step is to give the `cma-server` service a memory limit of 6 GiB or more in `docker-compose.yml`; 6 GiB gives 1 GiB. The container must then be recreated once sessions are idle and their sandboxes have stopped.